A DevOps engineer wants to separate cloud Cowork sessions that a timer kicked off from those set off by repository activity. He found a promising field in the session list, yet it is empty on every row.

The field is `scheduled_task_trigger` on a Compliance API remote session (a Cowork session in an Anthropic-managed cloud environment). It says what started the scheduled task's run that created the session:

- `scheduled`: the task's schedule
- `github_event`: a GitHub event
- `api`: a call to the task's endpoint
- `on_demand`: a request to run it now

On the list endpoint, `GET /v1/compliance/apps/sessions/remote`, it is always null, which accounts for his empty column. It is set only on sessions returned as the user's chat, and it is null when the trigger is not known. More values may be added, so his code should tolerate ones it has not seen.